**Q: We've got a customer who never answered our questions. I assume the intake skill in the claude-for-manufacturing plugin eventually times it out and declines it for us?**

No. Nothing in the intake form contract of Anthropic's claude-for-manufacturing plugin lets a timeout become a decline. The field that tracks an inquiry's life, `inquiry_state`, can be `open`, `stale` or `superseded`, and it has no `closed` or `declined` value. The `customer-inquiry-intake` skill, which produces the form, never writes `bid_decision_state: declined` either. Only an estimator does that. A silent customer can make the inquiry stale, but its bid decision stays in `draft` until a person rules on it.